`cache_read_input_tokens` and `uncached_input_tokens` are the two fields in `/v1/organizations/analytics/usage` rows that reveal the real prompt cache hit rate of an organization's Claude traffic; the rate comes from comparing the first with the second. Cache creation is counted apart from both, in `cache_creation.ephemeral_5m_input_tokens` and `cache_creation.ephemeral_1h_input_tokens`. Each row of this Usage and Cost Analytics API report also carries `output_tokens`.